Jun runs operations for a podcast platform and must check episode titles and descriptions against house rules. A colleague sent a guide whose main example is advertisements, and Jun doubts that it applies.

The guide, Anthropic's "Content policy enforcement with Claude" cookbook, says its pattern isn't tied to any one kind of content. The pattern has three parts: Claude compiles policy clauses into rules, Claude extracts typed fields from each submission, and a plain Python engine produces the verdict.

According to the cookbook, it fits anywhere content gets checked against a written policy. The listed uses are product listings, ad creatives, comments and reviews, job postings, seller profiles, video and podcast metadata, and marketing copy going through legal or brand review. Jun's episode descriptions fall under podcast metadata.